A chief financial officer's assistant asks the legal team to forward the review of withheld documents to an outside vendor who is estimating discovery costs. The in-house lawyer should pause. The privilege-log-review skill in Anthropic's claude-for-legal litigation-legal plugin warns about this in its own output template. The review reads log entries and underlying documents that are, by definition, privilege-candidate material, and the review output inherits that status.

The skill gives three instructions: keep the review with privileged materials, mark it appropriately, and don't circulate it outside the privilege circle, the people among whom the material stays protected. Its stated reason is that "Distributing it can itself waive protection." Before forwarding anything, the lawyer has to decide whether the vendor is inside that circle. If the vendor is outside it, the review should not be sent.